**Restore the roles before you choose the bucket again**

The Claude Console may accept an Amazon S3 bucket for a workspace even when the IAM roles that let Anthropic write to it have been removed. Put the roles back first, on any setup, and select the bucket only afterward. The unwritable save is possible on Claude Platform on AWS and in setups whose roles have fixed names, because Anthropic skips the check before saving for a previously used bucket that Enterprise Frontier Safeguards (beta) lists as **Draining**.